**Where in the response JSON does Claude put its description of a picture? I expected a field like "caption" or "labels".**

It arrives as ordinary text. In the Claude Messages API, the reply to an image question is shaped like a text-only reply: a `message` with role `assistant`, whose `content` holds a `text` block. Anthropic's vision example asks `claude-opus-5-6` "What is in the above image?" and gets this back (abridged):

```json
{
  "type": "message",
  "role": "assistant",
  "content": [
    {"type": "text", "text": "This image is a beautiful minimalist/flat-design illustration of a sunset landscape. ..."}
  ],
  "stop_reason": "end_turn",
  "usage": {"input_tokens": 1030, "output_tokens": 350}
}
```

The `usage` numbers, 1030 input tokens and 350 output tokens, belong to that one sunset illustration and short question.